**Carrying STS settings from the AWS CLI into Python**

After a shell test of Claude API Workload Identity Federation succeeds, the four example settings transfer unchanged to boto3. Each CLI flag has a Python counterpart:

- `--audience "https://api.anthropic.com"` becomes `Audience=["https://api.anthropic.com"]`.
- `--signing-algorithm RS256` becomes `SigningAlgorithm="RS256"`.
- `--duration-seconds 300` becomes `DurationSeconds=300`.
- `--region us-east-1` becomes `region_name="us-east-1"` when the STS client is created.

The JSON Web Token is then read from `resp["WebIdentityToken"]`, where `resp` is the result of calling `get_web_identity_token` on that client.